**After a refusal, I'd really like the second model to take over the turn rather than have me throw away everything. How do I build `messages`, and where does the reply go?**

This is the takeover path of a retry with Resumable Messages, a beta feature of the Claude API (header `resumption-2026-10-08`). It applies when the refusal's `stop_details.resumption.type` is `available_on_other_model` and you retry on another model with the token.

Make `messages` end in all the complete blocks of the turn, including the complete blocks from the refused response itself. The other model then takes over the turn. Its response begins with a `fallback` block. Don't open a new assistant message for it: append the response's `content` to the same `assistant` message that holds the earlier blocks.